**Q: If my URL policy in the Browser Toolset Quickstart only allows two domains, the browser can't contact anything else. Isn't that the whole point of it?**

The browser can still contact other hosts. The example driver in the Browser Toolset Quickstart (anthropics/claude-quickstarts) does no request interception, so the URL policy judges the address that the model asks for and not the browser's own requests. A redirect can reach a host that the policy would refuse, and so can an image or a script on an allowed page. The quickstart's README says to block those with egress rules, meaning restrictions on outbound network traffic.